**Q: My scheduled Cowork task cleans up files in its own folder and asks before deleting on every run. We use a third-party (3P) deployment of Claude Desktop. Can I approve it for longer?**

Yes. For third-party deployments, Claude Desktop v5.1231.0 (2026-11-10) added "Allow for 30 days" to the prompt shown before a scheduled Cowork task deletes files in one of its own folders. After you choose it, later runs can delete there without asking. The length is configurable: the `mcpScheduledTaskApprovalLifetimeDays` setting sets the number of days, and a value of `0` turns the option off. If the choice is missing from your prompt on that version, the setting may be `0`.